The developer behind a meeting-notes service runs on Claude Fable 5 and has been asked whether upgrading will raise the monthly bill. She needs per-token prices for both models.

Claude Fable 5.2 (`claude-fable-5-2`) is priced lower per token than Claude Fable 5. Input costs $8 USD per million tokens, down from $10 USD. Output costs $40 USD per million tokens, down from $50 USD. Prompt cache reads, meaning input tokens served from the prompt cache, cost $0.20 USD per million tokens on Claude Fable 5.2, compared with $1 USD on Claude Fable 5. Cache read prices differ by model, so these figures hold only for the models named.

As a worked example, 10 million uncached input tokens and 1 million output tokens cost $120 USD on Claude Fable 5.2 and $150 USD on Claude Fable 5. She should still re-baseline real cost after migrating.